**Seeing a delegation from spawn to report**

A delegation in a Claude Managed Agents (beta) team has three visible moments: the orchestrator spawns a worker, hands it a sub-question, and later gets findings in return. The events for those moments are, in order, `session.thread_created`, `agent.thread_message_sent` and `agent.thread_message_received`. One stream shows all three, because it follows the orchestrator's primary thread and condenses the entire run, with worker threads represented by their delegation traffic. That stream is the session-level event stream.